An inherited script at a garden-supply wholesaler writes product descriptions with Claude Haiku 4.5. The new owner wants it to reason a little more on tricky items, copies a "how hard to try" setting from a colleague's newer project, and wonders whether the model is even still available.

Claude Haiku 4.5 is still served, as the previous-generation Haiku. The copied setting does not apply, because Claude Haiku 4.5 has no `effort` parameter. Its reasoning is controlled through manual extended thinking, in which the request sets a token allowance for thinking with `budget_tokens`. To allow more reasoning, the developer uses `budget_tokens`.

Its limits are a 200K context window and 64K max output. The current model, Claude Haiku 5.5, offers 1M context, 128K output and `effort`, but it returns a 400 for `budget_tokens`, so a later upgrade means removing that setting.